**Briefing for administrators: who can use Claude for Apple Watch**

Anthropic has made Claude available on Apple Watch. The feature brings voice conversations with Claude to the wrist: a person can begin a new spoken conversation or approve actions from the watch.

*Plan coverage.* Every Claude plan is included. Anthropic lists six by name: Free, Pro, Max, Ultra, Team, and Enterprise.

*The Enterprise default.* Enterprise is the plan for which Anthropic states a default setting. At launch the feature was switched off for Enterprise, and turning it on is an action that an owner can take.

*Excluded organizations.* Availability on all plans does not mean availability to every organization. Anthropic says that Claude for Apple Watch isn't available to some organizations, and it names those that have enabled HIPAA as among them. The word "including" matters here: organizations with HIPAA enabled are one group within the exclusion, and Anthropic does not present them as the whole of it.

The off-by-default setting and the exclusion are separate conditions. The first is a starting state on Enterprise that an owner can change. The second is a statement that certain organizations cannot get the feature. An administrator fielding questions from members should establish which of the two applies before promising access.